**Q: I've built a skill folder for my weekly reporting routine. How do I get it into Claude?**

A custom skill, which teaches Claude your own workflow, is uploaded as a ZIP file:

1. Package the skill folder as a ZIP.
2. Click "Plugins" in the sidebar, or go to claude.ai/plugins.
3. Click "Add," then select "Upload plugin."
4. Upload the ZIP containing your skill folder.

The skill then appears under Your plugins.

If your sidebar still shows Customize, the route differs: go to Customize > Skills, click the "+" button, click "+ Create skill," and select "Upload a skill." Skills require code execution to be enabled.